# Case study: an agent that stops before the job is done

A team had built a refactoring agent on Claude Sonnet 4.5. That model is retired on Anthropic-operated platforms, where the team ran it, so they moved to Claude Opus 5.6. Had they been on a partner-operated platform, the date would have depended on the partner, because partners set their own retirement schedules.

The move suited the workload. Claude's latest models, Claude Opus 5.6 among them, keep their bearings in extended sessions by making incremental progress on a handful of things at a time. They show this particularly when a task spans several context windows, working for a while, saving state, and continuing with a clean window.

One problem remained in long runs: the agent sometimes wrote a summary and finished while work was still open. Claude can naturally try to bring its work to a close when it nears the context limit. The team's harness compacted context automatically, much as Claude Code does, but the prompt never mentioned it.

They added text saying that context would be compacted automatically and that progress and state should be saved to memory before the window refreshed. The addition ended with these sentences:

```text
Always be as persistent and autonomous as possible and complete tasks fully, even if the
end of your budget is approaching. Never artificially stop any task early regardless of
the context remaining.
```

This kind of addition fits harnesses that compact context or that allow saving it to external files.